**When a demand letter may become a tracked matter**

Some demand letters are material enough to be tracked as matters, and others can stay as demand-letter records only. In Anthropic's claude-for-legal repository on GitHub, that question comes up after two earlier steps are finished: the letter has been drafted and its post-send checklist has been written. At that point Claude is instructed to apply a materiality heuristic and to offer an entry in `~/.claude/plugins/config/claude-for-legal/litigation-legal/matters/_log.yaml`. The instruction belongs to the `/demand-draft` skill of the litigation-legal plugin.